One client, one credential is the rule for Claude API SDKs that use API version `2026-10-21`. Under Python v1, TypeScript v0 and C# v12, an API key and an authentication token could coexist on a client and both went out, in separate headers. The newer majors (Python 2.0.0, TypeScript 1.0.0, C# 13.0.0) stopped sending the key in `X-Api-Key`. It now uses the header that the token already used, `Authorization`, which is why a client keeps only one of them.